**Wizard finished. Anything to copy down before I close the tab? Our rule is enabled for two workspaces, if that matters.**

Yes, and it does matter. From the Claude Console's Connect workload wizard, note the federation rule ID (`fdrl_...`) and the service account ID (`svac_...`). Every Workload Identity Federation token exchange from your workload sends both of them, along with your organization ID.

Because your rule covers more than one workspace, the exchange must also include a workspace ID. Set `workspace_id` to one of the two workspaces, or the exchange fails. It also fails when the service account isn't a member of the workspace that the token is scoped to.